One insurance software vendor pays for a model to do everything from tagging incoming emails to analyzing tangled claims, and wants a dial for how much the model spends on each. It is moving from an earlier Opus model to Claude Opus 4.8.

The effort parameter on Claude Platform is that dial. It tunes Claude's intelligence against token spend: a lower setting gives up capability in exchange for faster speed and lower cost. Claude Opus 4.8 has five levels: `max`, `xhigh`, `high`, `medium`, and `low`. Effort is likely to matter more for Claude Opus 4.8 than for any prior Opus model, so the upgrade is the moment to experiment actively. The vendor can run the email tagging and the claims analysis at several levels and compare answer quality, token usage, and speed for each job.